While designing an internal asset database, Mei looks at a few skill identifiers and considers a fixed-width column plus a pattern check that rejects anything shaped differently.

That design could break later. In the Anthropic Terraform provider (`anthropics/anthropic`, public beta), the `anthropic_beta_skills` data source returns each skill with an `id`, a read-only string that is the skill's unique identifier. The provider's reference states: "The format and length of IDs may change over time." A rule built on today's length or pattern might therefore reject a valid ID in the future.

Mei stores the value as a whole string without assuming its size or structure, and exports it unchanged:

```hcl
data "anthropic_beta_skills" "all" {}

output "skill_ids" {
  value = [for s in data.anthropic_beta_skills.all.items : s.id]
}
```

Since `id` is unique, it still works as the key for each row in her table.